# Briefing: Thinking-token reporting in the Messages API

**What was announced.** Anthropic's changelog on claude.com carries an entry titled "See how many output tokens went to thinking." The entry is listed for API accounts, and it announced that Messages API responses now break thinking tokens out of the output tokens a developer is billed for. Thinking tokens are the portion of billed output tokens that went to thinking.

**Where the number appears.** Responses from the Messages API include this field:

```
usage.output_tokens_details.thinking_tokens
```

Its value tells how many of the billed output tokens were thinking tokens. The count describes part of the billed output total, so thinking tokens are a subset of that total.

**Why Anthropic says it matters.** The changelog states the purpose in one sentence: "You can see what thinking costs on real traffic and tune your budget from that." The claim has two parts. The first is visibility, since a developer can observe the cost of thinking on the requests an application actually sends. The second is adjustment, since those observations give a basis for tuning the budget.

**A condition for streaming.** Developers who stream Messages API responses should note when the figure is delivered. During streaming, the thinking-token breakdown arrives only on the final `message_delta` event, and no other event in the stream carries it.